**Is there a concrete example showing that BM25 really ranks passages with an ID higher? I'd like to see numbers.**

Yes. The Claude Academy course "Building with the Claude API" chunks a document by section, indexes it with BM25 (Best Match 25, a lexical search algorithm), and searches for "What happened with INC-2023-Q4-011?". The output lists these sections with their distances:

- Software Engineering: about 0.27
- Cybersecurity Analysis: 0.33
- Methodology: 0.94

Software Engineering and Cybersecurity Analysis both contain the incident ID, and both rank ahead of Methodology. For comparison, semantic search for that ID in the same lesson had returned a financial analysis section with no mention of the incident.